**Q: I keep hearing "generative AI" as if it were a separate thing from regular AI. Isn't it all just AI?**

Generative AI is one type of artificial intelligence, and its defining trait is that it creates new content. Other types of AI only analyze what already exists. To tell which kind you are looking at, ask whether the system produces new content or only examines material that is already there. The ability to create is what earns the label "generative." Claude Academy covers this distinction in the "Generative AI fundamentals" lesson of its AI Fluency Framework Foundations course, which also walks through how large language models (LLMs) like Claude work.